In the Claude marketplace, the developer tier called Verified marks plugins whose developers have had their identity verified by Anthropic. One plugin with that tier is filed under both the Marketing category and the APIs category and brings ad platforms such as Google Ads and Meta Ads into Claude. It is made by Markifact and named Ads by Markifact.